To review a stretch of GoHighLevel messaging, a user can have every message of the period read and converted into a table, numbers and topics. A request to export or download messages, SMS or emails is what calls for this work. In MakeBox's Conversations & SMS for GoHighLevel plugin on the Claude marketplace, the skill that performs it is `export-messages`.